Getting the Claude API's computer-use safety classifiers does not require giving up the rest of the computer-use-best-practices demo in anthropics/claude-quickstarts. It is enough to swap how one tool, `computer`, is declared. Execution of all tools remains local, and the explicit definitions of `computer_batch`, `browser`, `bash` and the others are untouched. The swap is made with the environment variable `CU_USE_HOSTED_COMPUTER_TOOL=true` or the equivalent config value:

```python
cfg.use_hosted_computer_tool = True
```